**More reps for the same variant**

A wide interval around `v3`'s score is tightened with more data for `v3`, and a `v4` directory is not needed for that. In a `/claude-api hillclimb` run on a Claude-powered app, the developer runs additional reps of the eval, adds the resulting rows to the existing ones and rebuilds the report, which recomputes from all rows present. Fairness requires giving the baseline extra reps too. The file that takes the appended rows is each variant's `results.jsonl`.